**A backup script that overwrote its own backup**

Daniel, a systems administrator at a university, downloads his Claude Desktop deployment's settings straight into one file. One night the key had expired, and in the morning the file held an error message where the settings used to be.

The Admin API returns the Enterprise Admin Console configuration from a GET request to `https://api.anthropic.com/v1/organizations/desktop_config`. The safe way to save it is to download into a temporary file and rename that file only on success:

```bash
curl -sS --fail-with-body https://api.anthropic.com/v1/organizations/desktop_config \
  -H "x-api-key: $ANTHROPIC_ADMIN_KEY" \
  -H "anthropic-version: 2023-06-01" \
  -o desktop-config.json.tmp \
  && mv desktop-config.json.tmp desktop-config.json
```

If the request fails, `mv` doesn't run. Daniel's saved `desktop-config.json` is kept, and the error message is in `desktop-config.json.tmp`. The key in `ANTHROPIC_ADMIN_KEY` needs the `read:desktop_config` scope, and `--fail-with-body` needs curl 7.76 or later.